**Q: I'm new to Elasticsearch. I have a list of chunk dicts with their generated context. How do I get them all into the BM25 index the way Anthropic's contextual retrieval example does?**

Load them in bulk. The `index_documents` method of the Python class `ElasticsearchBM25`, from the Claude Cookbook guide "Enhancing RAG with contextual retrieval" (September 13, 2024), turns each chunk into one action with an `_index` name and a `_source` payload. It sends the list with `bulk` from `elasticsearch.helpers` and then refreshes the index:

```python
actions = [
    {
        "_index": self.index_name,
        "_source": {
            "content": doc["original_content"],
            "contextualized_content": doc["contextualized_content"],
            "doc_id": doc["doc_id"],
            "chunk_id": doc["chunk_id"],
            "original_index": doc["original_index"],
        },
    }
    for doc in documents
]
success, _ = bulk(self.es_client, actions)
self.es_client.indices.refresh(index=self.index_name)
return success
```

One key gets renamed along the way: `original_content` in your dict becomes `content` in the index. The other four keep their names.